Farida, a platform engineer at a retail chain, serves Claude settings from her own server. She left one key out of the server's reply, expecting the value in the device profile to fill the gap. The app behaved as though nobody had set it.

That is how a bootstrap response works in Claude Desktop on third-party (3P). A bootstrap response is the configuration that the app fetches from the server a device points to, and when one is available, it is the effective configuration. A key that the server can set and the response omits is treated as unset; it isn't inherited from the profile. Farida adds the key to the response.

An exception runs the other way. Where a profile sets only app-behavior keys, the app ignores the response's values for the keys that it takes from the profile alone.